**Traffic on my internal tool is bursty, maybe one user every 20 minutes. My cron job pre-warms Claude's prompt cache every 15. Why do I still see misses?**

Fifteen minutes is longer than the entry lives. A pre-warm (a Claude Messages API request with `max_tokens: 0` that writes the cache without generating output) creates an ordinary cache entry, and the time to live, or TTL, applies to it like any other. The default TTL is 5 minutes, so keeping that cache warm takes a fresh pre-warm request no less often than every 5 minutes. When the gaps between user requests are longer, as yours are, switch to the 1-hour cache duration by setting `"ttl": "1h"` on the breakpoint instead of relying on the 5-minute default.